Members of an organization in Claude for Government cannot use Claude until that organization has its own seat tier, in the case where the tenant had no seats to distribute during setup. Having none to hand out does not block the tenant administrator, who can keep going through the tenant setup wizard. The message about having no seats to distribute appears on the wizard's **Seats and spend caps** step.